`extra_headers` in the Python `anthropic` package 2.0.0, which uses Claude API version `2026-10-21`, controls a request's key through `Authorization`. Setting that entry to `omit` keeps the key off the request, and setting it to a bearer string sends a different key for that request. The older entries have stopped working as intended: omitting `X-Api-Key` leaves the key on the request, and assigning another key to it sends two keys.

```python
# Keep the key off one request
extra_headers={"Authorization": omit}

# Send another key with one request
extra_headers={"Authorization": f"Bearer {other_key}"}
```